**Getting `xhigh` on older Claude Code versions with Bedrock, Agent Platform, or a gateway**

On Amazon Bedrock, Google Cloud's Agent Platform, or a Claude apps gateway, Claude Code releases earlier than v2.1.347 give you no way to reach `xhigh` effort through a prompt keyword. Choose the level directly instead:

```text
/effort xhigh
```

The same approach works in any other situation where the `ultrathink` keyword, which normally can bump a single turn up to `xhigh`, is unable to do so.